**How does a refreshed customer token get into my agent's sandbox?**

*My back end refreshes Linked billing OAuth tokens fine. Does Anthropic push the new one to the sandbox, or is that on me?*

Delivery is yours to build. In Claude Platform Linked billing (an OAuth beta), your back end sends each new customer access token to code inside the sandbox, over a channel you create. That receiving code runs as the agent's user and stores the token in a directory called `credentials`, with mode `0700`. In Python, where `config_dir` is a `Path` to the config directory:

```python
credentials_dir = config_dir / "credentials"
credentials_dir.mkdir(mode=0o700, parents=True, exist_ok=True)
```

Inside that directory, write a new file with mode `0600` and rename it over the old one, so the agent never sees a partial file.